The leaderboard at a mobile banking app team stores Claude Code stats in a dictionary keyed by email address, and some people's totals look too low. Each new row for a person overwrites the previous one.

A record from the Claude Code Analytics API covers one combination of dimension values, not a person's whole day. An actor, meaning a user or an API key, gets a separate record for each combination of `terminal_type`, `customer_type`, `subscription_type` and `is_remote`. Someone who worked in `vscode` in the morning and `tmux` in the afternoon appears in two records for that date.

The leaderboard should accumulate rather than replace: for each actor, add up the values from all of that actor's records, across every page of the response, to get daily totals for sessions, lines of code, commits or cost. Requests to `/v1/organizations/usage_report/claude_code` use Admin API credentials.